The enterprise gap analysis is a Scale-stage exercise in Anthropic's Founder's Playbook. A founder picks their three most demanding prospects, or identifies three ideal customers they would love to sign. They then ask Claude what documentation, SLAs (service-level agreements) and support infrastructure an enterprise procurement team at each account would expect before signing a multi-year contract, and where the startup currently falls short. The founder uses the output to sequence technical and documentation work across Claude Code and Claude Cowork.